On Monday, Ingrid finds that her Team organization has changed how Claude is set up, and she worries about a half-finished soil microbiome analysis from last week. She ran it with Claude Science (beta), Claude's scientific research tools, in a Cowork task on her computer.

Her organization has moved to **Chat and Cowork unified**. When that happens, Claude Science moves from Cowork tasks to chats, so her research work now takes place in chat.

Her earlier Cowork tasks haven't become unreachable: Ingrid can still open them. To continue the microbiome analysis, she starts a new chat and adds the earlier task's files to it. In chat, Claude Science is available on web, desktop, and mobile, and she can share a link to the analysis with teammates.